A URL returned by the publish call in the current run is the condition for reporting a dashboard update, such as "Updated the Operations Command Center". The wording must concern a call that ran and never a schedule, so a promise like "the dashboard will update every morning" is ruled out: the plugin contains nothing that would cause it. The rule binds skills in Anthropic's Claude for Manufacturing plugin, whose scheduling document refers to `live-dashboard.md` for it.